**Q: Our admins defined several custom roles in Claude Enterprise. Can I fetch what each one actually allows, without clicking through the settings?**

Yes. The Admin API offers three read endpoints for custom roles:

```
GET /v1/organizations/rbac_roles
GET /v1/organizations/rbac_roles/{rbac_role_id}
GET /v1/organizations/rbac_roles/{rbac_role_id}/permissions
```

The first lists your organization's custom roles, and the second reads one by ID. The third is the one you're after, since it returns the permissions that the role grants.

These endpoints exist only for Claude Enterprise (claude.ai) organizations. An Enterprise Admin API key with the `read:members` scope can call them, and so can one with the read-only `read:org_audit` scope. All three are `GET` calls, as the API has no way to change a custom role.